**I'm about to remove an older Opus from our Claude Desktop model list. Where does work that was using it end up?**

In Claude Desktop on third-party (3P) 20.10192.0 or later, a chat, task, scheduled task, project, or Code session whose model has left the list continues on a model of the same family, here Opus, of the same or a newer version. The app uses the entry marked `isFamilyDefault`, or else the newest one.

The work goes to the default model instead if no such model is listed, or if `alwaysStartWithDefaultModel` is `true`.

One exception applies in version 20.24353.0 or later: for a project chat's thread, the app first tries the model saved in the project's settings, even when `alwaysStartWithDefaultModel` is `true`.